On Monday afternoon Claude was reading build logs from S3 for a game studio. By Tuesday it couldn't reach the bucket, although nobody had touched the settings. Jonas, the studio's DevOps lead, had filled in the connection with short-lived credentials issued by AWS STS.

Temporary STS credentials do work in a Claude Tag custom connector with the **AWS SigV4** credential type, but they expire on their own schedule, and the connector stops working when they do. To rotate them, Jonas has to re-enter all three values: the access key ID, the secret access key and the session token.

The recommended setup, where possible, is long-lived credentials from a dedicated IAM user, meaning an account made for the connector and separate from Jonas's personal login. That setup uses only the access key ID and secret access key, since the session token field is needed only for temporary STS credentials.